A high-volume pipeline that assumes every response contains a usable answer has a gap when it runs on Claude Haiku 5.5. The model's safety classifiers can end a response, and no server-side fallback is available for this model to cover that case. The application detects the situation by checking the stop reason, which is reported as `stop_reason: "refusal"`, and handles it in its own code.